A valid signature alone doesn't show that a service is looking at a Claude Code session token. Environment secrets, runner tokens, and work orders for self-hosted environments share the session tokens' signing key set, so the signature can't tell them apart. They differ in role. A session token from `CLAUDE_CODE_SESSION_ACCESS_TOKEN` carries the exact value `session_worker` in its `ccr:role` claim, and any other value is grounds for rejection. Self-hosted environments are offered in public beta on Team and Enterprise plans.